Roughly 20 failures in a row get an Anthropic webhook endpoint for Claude Managed Agents disabled automatically, and every non-2xx response counts as a failure that prompts another try. Throwing on a permanent problem would only add to that streak. When Linear has closed the agent session, the install was revoked, a token refresh was refused, or the organization has no token, retrying changes nothing, so the Linear × Claude Managed Agents bridge quickstart writes a log entry and acknowledges the event.